At the end of term, a school-timetabling vendor wants to refresh the memory of every campus's planning agent on the same evening. The engineer's loop would start one cleanup job per campus as fast as it can, and she asks what caps the pace.

Each job is a dream, the asynchronous Claude Managed Agents feature that reads a memory store and past sessions and produces a reorganized store. While dreams are in research preview, default rate limits apply to dream creation. Every Python SDK call to `client.beta.dreams.create` in her loop creates a dream and falls under those defaults.

If the defaults are too low for the end-of-term burst, the way to get higher limits is to contact support at https://support.claude.com. Her schedule should also allow for run time, because dreams typically take minutes to a few hours.